**When several sub-agents each read a different report, how do I keep track of which output came from which file?**

Label each block. The Claude Cookbook recipe "Using Haiku as a sub-agent" (published March 13, 2024, written in Python with the `anthropic` library) uses Claude Haiku 5.5 sub-agents to extract information from Apple's four FY2023 quarterly statement PDFs. A sub-agent here is a model call that handles extraction, while Claude Opus 5.5 writes the final response. In the displayed results, each extraction sits inside an XML tag whose attribute names the quarter:

```xml
<info quarter="Q3">...</info>
<info quarter="Q2">...</info>
```

The Q3 block is followed directly by the Q2 block. The `quarter` attribute ties every table and note within a block to the quarter it was extracted from.